**Decision Guide: Choosing a Stytch MCP Server Tool**

The Stytch plugin in the Claude marketplace gives an AI assistant the Stytch MCP Server, whose tools are named operations on a Stytch Project. This guide matches common goals to the tools that the plugin's listing names.

**To see or start a project.** Use `listProjects` to list projects and `createProject` to create one. These are the two project tools in the listing.

**To work with public tokens.** Three tools apply: `createPublicToken` makes a token, `getAllPublicTokens` retrieves them all, and `deletePublicToken` removes one.

**To work with secrets.** The choice is between `createSecret` and `deleteSecret`, the only two secret tools listed.

**To check or change password rules.** Reading the password strength configuration calls for `getPasswordStrengthConfig`, and setting it calls for `setPasswordStrengthConfig`.

**To check or change SDK settings.** First decide whether the Consumer or the B2B configuration is meant, because each has separate tools. Consumer settings are read with `getConsumerSDKConfig` and changed with `updateConsumerSDKConfig`. B2B settings are read with `getB2BSDKConfig` and changed with `updateB2BSDKConfig`.

For password strength and for both SDK configurations, each tool that changes a setting has a matching get tool, so the current configuration can be read as well as modified.